# Decision guide: which Claude Code 2.1.248 feature fits the situation

Claude Code 2.1.248 added or improved several flags and commands. Each case below pairs a situation with the one that applies.

**The session should not run commands or code.** Start it with `--restricted`, or set `CLAUDE_CODE_RESTRICTED=1`. The built-in tools that run commands or code are removed along with `WebFetch`, except for any named in `--tools`. Three other effects come with this choice: file tools stay inside the working directory, `bypassPermissions` is refused, and user, project and local settings files are ignored.

**A self-hosted runner should register under something other than its hostname.** The hostname is only the default label. Override it with the environment variable `SELF_HOSTED_RUNNER_CLIENT_LABEL` or with this flag:

```bash
claude self-hosted-runner --client-label <label>
```

**A member needs a higher usage limit.** Run `/usage-credits` to request one from the admin. This release added the command for Enterprise trials, self-serve Enterprise, and Enterprise organizations billed through AWS Marketplace.

**It is unclear whether a pull request's repository is reachable.** Before launch, `/ultrareview <PR#>` checks that the GitHub account connected to the user's Claude account can access the repository. If it cannot, the command explains how to fix the problem. Earlier, the failure came after the cloud session started.

**The repository is very large.** Look for the warning in `/web-setup`, which appears when the GitHub CLI token lacks the `workflow` scope. Pushes to very large repositories can be rejected without that scope.